**Service professionals and restaurants in the Yelp plugin for Claude: a comparison**

The Yelp plugin, which can be added to Claude from its Claude marketplace listing (claude.com/marketplace/plugins/yelp), is for discovering and connecting with local service professionals, restaurants and other nearby businesses. What "connecting" means depends on the type of business, and the listing describes two specific routes.

| | Service professionals | Restaurants |
|---|---|---|
| Action offered | Request a quote | Check reservation availability and book a table on Yelp |
| How it is done or limited | The user chooses a service and answers project questions | Available only for supported restaurants |

With a service professional, the outcome is a quote request. The user first picks the service that is wanted and then responds to questions about the project.

Restaurants work differently. Here the user can see whether reservations are available and can book a table, and the booking takes place on Yelp. The listing attaches a condition to this route: it applies to supported restaurants, so appearing in a search does not by itself mean that a restaurant's availability can be checked or a table booked this way.

A third option is not tied to either category. The plugin lets users open business pages on Yelp, where they find more detailed business information, reviews, hours, menus and photos. Someone weighing a restaurant might open its page to read the menu and hours, while someone weighing a service professional might open a page to read further reviews before asking for a quote.